The lobby screen at a poetry festival will show a fresh haiku being typed out by Claude. The volunteer coding it in Java has the client ready but doesn't know how to describe the request.

In the Anthropic Java SDK, the streaming method `createStreaming` takes a `MessageCreateParams`, assembled with a builder. The builder sets the model, the token limit and the user's message, and `.build()` finishes it:

```java
MessageCreateParams params = MessageCreateParams.builder()
    .model("claude-opus-5-6")
    .maxTokens(64000L)
    .addUserMessage("Write a haiku")
    .build();

try (StreamResponse<RawMessageStreamEvent> streamResponse = client.messages().createStreaming(params)) {
    streamResponse.stream()
        .flatMap(event -> event.contentBlockDelta().stream())
        .flatMap(deltaEvent -> deltaEvent.delta().text().stream())
        .forEach(textDelta -> System.out.print(textDelta.text()));
}
```

The token limit `64000L` is written as a Java `long` literal, and `claude-opus-5-6` is passed as a plain string.